**Test a Telemetry Destination on Claude Platform on AWS**

On Claude Platform on AWS, the Test a Telemetry Destination endpoint is reached at `aws-external-anthropic.$AWS_REGION.api.aws`, and the request is signed with AWS SigV4. It carries the AWS access key pair, the session token in `x-amz-security-token` and the workspace ID in `anthropic-workspace-id`. `$DESTINATION_ID` is the destination that receives the test span.

```bash
curl https://aws-external-anthropic.$AWS_REGION.api.aws/v1/organizations/telemetry_destinations/$DESTINATION_ID/test \
    -X POST \
    -H 'anthropic-version: 2026-10-21' \
    --aws-sigv4 "aws:amz:$AWS_REGION:aws-external-anthropic" \
    --user "$AWS_ACCESS_KEY_ID:$AWS_SECRET_ACCESS_KEY" \
    -H "x-amz-security-token: $AWS_SESSION_TOKEN" \
    -H "anthropic-workspace-id: $ANTHROPIC_AWS_WORKSPACE_ID"
```